`test-fixtures/corpus/threads/INC-2041.md` is a file in Anthropic's oncall-kit repository on GitHub (anthropics/oncall-kit), a reference implementation for putting Claude in a team's incident channel. Its heading marks it as "FICTIONAL — test fixture". The file imitates an incident channel thread dated 2026-07-03: alerts-bot reports `deploy-error-rate` firing, a responder named Priya Shah rules out a flaky canary, diffs the release, records the root cause as "error spike post-release; canary missed it (too small sample)", rolls back, and resolves the incident at +29m. It is one of the invented threads kept in that directory.